**Q: We generate long reports with Claude Haiku 4.5 over flaky Wi-Fi. Whenever the stream times out, we throw everything away and start over. I assumed that's the only option?**

Usually it isn't. On Claude 4.5 models and earlier, including `claude-haiku-4-5-20251001`, a streaming Messages API request interrupted by network issues, timeouts or other errors can be resumed from where it stopped. That saves re-processing the entire response. You keep the content already received and send a new request that includes it as the beginning of an assistant message.

Some limits apply. Tool use and thinking blocks cannot be partially recovered, so resume from the most recent text block. If the stream used structured outputs or strict tools, discard the partial output and send the request again. Claude 4.6 and later models resume through a user message instead.